Exporting the notes that people saved with their attestations is not possible through `GET /v1/compliance/organizations/{organization_id}/security_posture` in the Compliance API, even when the Security posture page shows such a note. A key with neither `read:compliance_user_data` nor `read:org_audit` sees `not_permitted` and also receives `null` for each `attested_by`. Otherwise the response says `not_enabled`: comments are not returned for the organization, and one may still exist. Both values appear in `comments_status`, and each attestation's `comment` is `null` either way.